# Plugin marketplaces that Anthropic publishes for Claude Code

In Claude Code, a marketplace is a catalog of plugins. A repository defines one in a file at `.claude-plugin/marketplace.json`, and that file is the catalog itself: anyone who opens it on GitHub can read what the marketplace offers.

Anthropic's official marketplace is called `claude-plugins-official`, and it lives in the GitHub repository `anthropics/claude-plugins-official`. An install command in a Claude Code session names the plugin first and the marketplace second, joined by `@`:

```
/plugin install commit-commands@claude-plugins-official
```

A user normally doesn't have to add this marketplace by hand. Claude Code adds it the first time an interactive terminal session starts. Two things can block that step: a managed policy, or the `CLAUDE_CODE_DISABLE_OFFICIAL_MARKETPLACE_AUTOINSTALL` variable.

The word "official" describes the catalog, not the authorship of each entry. Most of the plugins listed come from partners and other authors, for example tool vendors whose plugins connect Claude Code to their services. Anthropic maintains a smaller group of its own, which includes `commit-commands`, `code-review`, `feature-dev`, and the language server plugins. The list of entries changes often.

Anthropic also publishes marketplaces devoted to particular topics, among them `anthropics/skills` and `anthropics/knowledge-work-plugins`. A user adds one of these from inside a session with `/plugin marketplace add <owner>/<repo>`:

```
/plugin marketplace add anthropics/skills
/plugin marketplace add anthropics/knowledge-work-plugins
```